**Question: Three researchers are running in parallel and one has wandered off topic. What do I add to the interrupt so that it only hits that one, and does the same trick work on the coordinator?**

Add `session_thread_id` with that researcher's thread ID. Each subagent in a Claude Managed Agents (beta) multiagent session has its own thread, and the field aims `user.interrupt` at a single one. In Python, with `thread_id` holding the target:

```python
client.beta.sessions.events.send(
    session.id,
    events=[{"type": "user.interrupt", "session_thread_id": thread_id}],
)
```

Leave the field off and every non-archived thread is interrupted. The coordinator's primary thread needs more care: with dynamic workflows on, an interrupt naming it treats open workflow runs and their threads exactly as an interrupt with no `session_thread_id` would.